**Code review nitpick: a colleague wants my `events.send` call moved inside the `with ... stream` block. Does the order really matter for Claude Managed Agents?**

Your colleague is right. In Claude Managed Agents (beta), a session's event stream delivers only the events emitted after it opens. If the `user.message` goes out first, the agent can start emitting events before you're listening, and those early events never appear on your stream. That's a race condition. Open the stream, then send, as in this Python SDK example:

```python
with client.beta.sessions.events.stream(session.id) as stream:
    client.beta.sessions.events.send(
        session.id,
        events=[
            {
                "type": "user.message",
                "content": [{"type": "text", "text": "List the failing tests"}],
            },
        ],
    )

    for event in stream:
        print(event.type)
        if event.type in ("session.status_idle", "session.error"):
            break
```